The buyer keeps two actions when sourcing a part through Anthropic's Claude for Manufacturing plugin: sending the supplier emails and choosing the winner. The plugin covers the rest, drawing on the approved supplier list, drafting a message for each supplier, following up with non-responders while leaving the event open to them, normalizing bids and noting their gaps, and comparing them at every quantity break with a recommendation. After the decision, who and when are logged and the chosen price becomes a sourced outside-processing line in the quote. The skill is `supplier-quote-request`, and it never makes the award itself.